Claude has to be told what counts as unsafe before it assesses a batch of user messages against an application's policy. The batch content moderation prompt in Anthropic's Python example opens with "Determine the messages to moderate, based on the unsafe categories outlined below." Further down, past the messages themselves, it lists those categories one per line. The list is produced from the `unsafe_categories` collection:

```python
"\n".join(unsafe_categories)
```

The joined text is set apart from the rest of the prompt by an opening `<categories>` tag and a closing `</categories>` tag.